**Decision guide: what the audience changes in the S&P Global tear-sheet skill**

The tear-sheet skill in the S&P Global plugin (anthropics/financial-services) saves retrieved S&P Capital IQ data to intermediate files in `/tmp/tear-sheet/` before it writes the document. No audience has to produce every file. The audience reference files decide which query steps apply, and files irrelevant to the current audience need not be created. The cases below cover four audience-dependent files and the earnings emphasis that Content Quality Rule 12 sets.

**If the reader is in Equity Research,** the run uses `consensus.csv` (`metric,fy_year,value,source`), which no other audience needs, along with `earnings.txt`. Earnings highlights concentrate on segment-level performance and consensus beat/miss. Neither `relationships.txt` nor `ma-activity.csv` applies.

**If the reader is in IB/M&A (investment banking),** the run uses `ma-activity.csv` (`date,target,deal_value,type,rationale,source`), `earnings.txt` and `relationships.txt`. Highlights turn to margin trajectory and strategic commentary.

**If the reader is in Corp Dev (corporate development),** `ma-activity.csv` and `relationships.txt` apply, and `earnings.txt` does not.

**If the reader is in Sales/BD,** both text files apply, while the consensus and M&A files do not. Highlights draw out strategic themes that create conversation angles.

Both text files are structured. `earnings.txt` holds the quarter, date, key quotes, guidance and key drivers. `relationships.txt` lists customers, suppliers, partners and competitors, each with descriptors.

Rule 12 adds one constraint across cases: Claude is told not to reuse the same earnings bullets between tear sheet types, even when they describe the same call.